Calls to `api.anthropic.com` can continue after a Claude Code user behind an LLM gateway proxy has turned off nonessential traffic. One source is the domain safety check of the WebFetch tool, which the setting `skipWebFetchPreflight: true` disables for networks that block the host. Separately, the first interactive terminal session still adds the official plugin marketplace, which is stopped through a different control. Neither request is covered by `CLAUDE_CODE_DISABLE_NONESSENTIAL_TRAFFIC=1`.